One developer at a pet-supply retailer owns two Claude integrations: a live shopping helper on the Messages API and a bulk review classifier on the Message Batches API. After a brief failure of the company's key service, she starts writing retry logic for both, but only one needs it.

The workspace uses customer-managed encryption keys (CMEK), with the key held in the retailer's key management service (KMS). When a Messages API request fails because Anthropic can't reach that key, it returns a 503 error with the code `cmek_key_unreachable`, and the request can be retried. The shopping helper needs that retry in its own code.

The Message Batches API retries such requests itself until the key is available or the batch expires. A disabled key is a separate case: Messages API requests then return a 400 error with the code `cmek_key_disabled`.